**Our audit script treats every `rbac_role_permission_removed` event as proof that the role had that permission until then. But I just found one for a permission the role never had. Is the feed wrong?**

No, the script's assumption is wrong. In the Claude Compliance API feed (`GET /v1/compliance/activities`), a request to take permissions away from an RBAC custom role produces one `rbac_role_permission_removed` activity for each permission named in the request. That count includes permissions the role was already missing. The design means that a retried request still leaves a complete audit record. So the activity tells you that a removal was asked for, and by which `actor`, but it doesn't establish that the role held the permission beforehand.